Working from her kitchen table, freelance developer Priya is writing a Zoom chatbot for a wedding-planning agency. She wants to see real events from Zoom hit the code on her laptop without deploying after each edit.

For this, the deployment guide in the team-chat skill of the partner-built Zoom plugin (Anthropic's knowledge-work-plugins repository) says: "Use a tunneling tool to expose your local development host over HTTPS for webhook testing." A webhook is a call that Zoom makes to the integration's endpoint, and a tunneling tool gives a local machine an outside address that forwards traffic to it.

The reason lies in the guide's basic requirement that Zoom must be able to reach the webhook endpoint over public HTTPS. Priya starts her app locally, opens a tunnel to it, and uses the tunnel's HTTPS address as her endpoint for testing. The guide names no specific tool, and offers this for local testing.